**What learners build in AI Fluency for Scientists (beta)**

"AI Fluency for Scientists (beta)," a Claude Academy course for working life scientists, has learners build three things. The first is a workspace where Claude already knows their research, so they can stop explaining it. The second is an agent that finds the new papers in their field and reports to them every week. The third is a five-task benchmark that shows whether a new model is better at their work.